**Removing or switching off a plugin in Claude for Government**

Getting rid of an unwanted plugin in Claude Desktop is possible even when Claude for Government administrators configured it for automatic installation, and it will not come back on the device where it was removed. Turning the plugin off is a separate choice, and it can be turned on again. Both actions, along with a view of what the plugin provides, are found by going to **Plugins** and opening the installed plugin.